**Two checks before repeating a hung upgrade**

An unfinished index build starts over if you launch another `helm upgrade` of self-hosted Claude Managed Agents too soon after a hang or timeout. Repeating the database migration is safe, yet its Kubernetes Job is still at work once Helm has given up. Look at two things before retrying. With `$server` holding the server Deployment's name, `kubectl -n cma-server logs job/$server-migrate` prints the migration log and `kubectl -n cma-server get job $server-migrate` shows the Job's status. When nothing is wrong in the log, wait for the Job to finish, because big databases can take more time, and then rerun `helm upgrade`.